**Q: Does the commit message format matter in Anthropic's C# SDK repo, or is it just tidiness?**

It has a functional effect. The anthropic-sdk-csharp repository uses Conventional Commits, a format in which the message starts with a type and may carry a scope, and those messages drive release-please (the release automation) and the changelog. The repository's CLAUDE.md guide gives these examples of the types, and its list is open-ended:

- `feat(scope):`
- `fix(scope):`
- `chore`
- `docs`
- `refactor`

Because release-please and the changelog depend on these prefixes, contributors to the `Anthropic` package and the platform packages in the repository should write their commits in this form.